# Configuration review: Claude Desktop SSH sessions on v3.6556.1

An administrator submitted these values for Claude Desktop's `allowedWorkspaceFolders` key, the list of folders that are allowed, to be applied on SSH hosts. The review follows the rules that v3.6556.1 (2026-10-22) introduced.

```text
1. work
2. ~/work/../shared
3. \work               (Windows host)
4. ~/work/current      (a symbolic link; ~/work is to be listed too)
5. ~/Work/%X%/a        (read-only)
```

**Lines 1 to 3: rejected.** On an SSH host, v3.6556.1 left out any entry that is not a full path for that host or that contains `..`, and an entry left out allows nothing. Write `~/work` for line 1, `~/shared` for line 2 and `C:\work` for line 3.

**Line 4: rejected.** A symbolic link listed inside another listed folder is left out as well. List the folder that the link points to.

**Line 5: wider than intended.** No `%VAR%` is supported on an SSH host. Before this release, a read-only entry with an unset or unsupported variable was ignored. Version 3.6556.1 made the folder holding the variable read-only, so this line makes all of `~/Work` read-only. An entry that starts with the variable does that to every allowed folder. The exception is a variable that only another operating system sets: `%APPDATA%` on macOS or on an SSH host still leaves the entry without effect there.

**A related request.** The submission also points `sshClientPath` (beta) at Git for Windows' `ssh.exe` on Windows devices. Version 3.6556.1 accepted that program, or another OpenSSH 8.5 or newer under Program Files, where device management, or the bootstrap server it names, sets the key and also sets `sshTransport` to `system-openssh`. The submission lacks `sshTransport`, so add it.